**Q: House style is stored in the shared claude-for-legal company profile, right?**

No, house style stays with each plugin. The cold-start-interview skill of the ip-legal plugin, which conducts its setup interview, divides the questions into two groups. The shared company profile holds practice setting, company name, industry, what the company sells, size, jurisdictions, regulators, risk appetite and escalation names. Claude is told not to ask these again if the profile already exists. Plugin-specific questions, such as playbook positions, review framework, house style and supervision model, are kept per-plugin. A saved company profile therefore removes only the first group from the ip-legal interview.